Claude Code's sandbox starts some programs for its own use, such as its network bridge. As of Claude Code 2.1.325, these programs run without Claude Code's sign-in tokens and API keys in their environment. A related change in the release covers ripgrep, local git commands and the sandbox runtime's own helper programs, which now run without the mTLS client key's passphrase in their environment.